**Picking up a remote task after coming back to Claude Desktop**

You return to Claude Desktop and find that a task running over SSH halted in your absence, perhaps because Claude needed an approval or an answer while Desktop was disconnected. Getting it moving again happens inside Desktop, in the session that holds the task. Once that session is open, either write a message in the task's conversation or select the **Try again** button.